Under TypeScript nodenext, a `.ts` file must be imported with a specifier such as `./mod.js`. In a code migration, a quirk like this gets rediscovered by every implementer (each agent translating files) unless it is settled a single time in advance. To prevent that repetition, the Claude Code Migration Kit has the target module system's import specifier convention recorded in the rulebook, `templates/RULEBOOK.md`, which offers the nodenext case as its illustration.